The rules for customers without Enterprise Frontier Safeguards (EFS) are what a platform follows when its non-EFS workspace on Claude Platform refuses a request with a particular approval error. Which workspace returned the refusal matters, because the same code is also one of three that a workspace with EFS on can return. The code that can come from either kind of workspace is `access_transparency_not_approved`.